**Lecture notes: connection direction and MCP tunnels**

Every network connection has a side that opens it. That detail explains what MCP tunnels are for.

Consider a Model Context Protocol (MCP) server that lives in a private network. If a connection to it were opened from outside, the firewall would have to let that traffic in. Some networks can't allow inbound traffic from Anthropic's IP addresses, which rules out that arrangement. MCP tunnels are the feature for this situation: they let Claude use an MCP server in such a network.

An MCP tunnel gives Claude a path to the private server, and the tunnel's connections begin on the inside of your network. Since they start there, the firewall needs no inbound rules.

Whether you can use a tunnel yet depends on the product. MCP tunnels are available in Claude Enterprise, while on Claude Platform they are in research preview. Being available in Claude Enterprise still involves a step: the organization asks its Anthropic account team for access.

**Illustration.** A company's members use claude.ai under Claude Enterprise and want Claude to query a private MCP server. The network team says that it can't admit inbound traffic from Anthropic's addresses. The reasoning runs as follows:

- The inbound restriction is one of the conditions that call for an MCP tunnel.
- The tunnel fits the restriction, because its connections start inside the company's network and no inbound firewall rule is added.
- The users work in claude.ai, so the relevant product is Claude Enterprise.
- The next action is to ask the company's Anthropic account team for access.